Putting `policyHelper` or `wslInheritsWindowsSettings` into a Claude apps gateway policy has no effect, because Claude Code accepts those only from OS-level policy sources. What the gateway delivers takes the place of server-managed settings and sits at the managed tier, outranking user and project settings. Its format will be familiar to anyone who has shipped `/etc/claude-code/managed-settings.json` or an MDM profile: the same schema, written in YAML. That complete document is the value of the policy's `code` or `cli` key.